Two people handle all the social posts for a community theatre, and both have other duties. Last season they planned daily posts, fell behind within weeks, and never agreed on who signs off. Their producer, Dev, wants a schedule they can keep.

The Social Posts Skills - Automations.app plugin in the Claude marketplace includes social-content-calendar for this purpose. According to the listing, the skill develops a realistic organic social editorial calendar along with an approval workflow, which is the sequence of sign-offs a post passes through. It bases both on three things: themes, production capacity and known goals. For Dev, the themes might be the season's shows, capacity is what two part-time people can make, and the goal is one the theatre has already set. Because capacity is an input, the plan is meant to reflect the hours the pair really has.